**Q: Eve Legal sends everything through one Claude model, correct?**

It doesn't. Eve Legal, the AI-native platform for plaintiff-side law firms, splits work between Claude models by how demanding it is. At the time of Anthropic's case study on the company, Claude Opus 4.8 was the production default for the platform's most complex work. Eve routed its hardest scenarios and its long, multi-turn tasks to Claude Opus, and it used Claude Sonnet for lighter extraction work. So there were two tiers: Opus for the difficult and extended jobs, and Sonnet for the lighter extraction.